Halfway through a long turn, the manager of an online bookshop edits her cataloging agent's session and reports that nothing changed. She also wants to know what the job has cost so far.

Claude Managed Agents (beta) applies session updates on the next turn, so the turn in progress is unaffected by her edit. The confirmation is `session.updated`, emitted when the update request changed at least one field. It includes only the fields that changed, so the shop's settings screen should merge them in, not replace its whole record.

For spend, the app reads `session.usage`, a snapshot of the session's cumulative usage totals and tracked list cost. Because it is cumulative, the latest snapshot is the figure to display. It also carries the session's budget if there is one. A budget's amount is in cents, so "500" is $5.